Giving just one Claude API request an OpenTelemetry conversation ID such as `conv_42` is done on a copy of the Anthropic Python SDK client. Build a dict from the client's current tracing settings, add the ID, hand the dict to `with_options` as `open_telemetry`, and call `messages.create` on the result. The key that carries the ID is `conversation_id`.

```python
# client is an existing Anthropic client
settings = {**client.open_telemetry, "conversation_id": "conv_42"}

message = client.with_options(open_telemetry=settings).messages.create(
    model="claude-opus-5-6",
    max_tokens=1024,
    messages=[{"role": "user", "content": "Hello, Claude"}],
)
```